A developer at an asset manager is setting up an automated earnings workflow. It runs as a managed-agent session with no Office application open, yet the analysts still expect an Excel file at the end. She needs a way to create the workbook when there is no live spreadsheet to control.

The Earnings Reviewer plugin in the Claude marketplace includes the xlsx-author skill for this case. According to the listing, xlsx-author produces a .xlsx file on disk instead of driving a live Excel workbook. The listing calls this mode headless, meaning the file is written without an open app. It is intended for managed-agent sessions with no open Office app, which describes the developer's setup, so xlsx-author is the skill in the plugin that can give her analysts their spreadsheet as a saved file.